**A safety net for nearly every prompt to Claude**

Anyone who needs consistent, useful results from Claude benefits from a default habit: state in the prompt what the response should look like, including its length, structure, contents or style. This habit applies to almost every prompt, because it works as a safety net. Such statements are called output quality guidelines in Building with the Claude API, the Claude Academy course that recommends them.